Right-to-work and tax-withholding forms differ by country, so a new hire in the US needs an I-9 with supporting documents plus a W-4 and its state equivalent, while hires elsewhere get local equivalents chosen from the `Country` value in the `## Business context` block. Alongside those forms go an offer letter, employment agreement, direct deposit, emergency contact and policy acknowledgments. A driving role adds a driving record consent, and work that requires certifications adds copies of them. Together these items make up the paperwork group of the onboarding checklist in hiring-screener, a skill in the Small Business plugin by Anthropic.